# Design note: how Claude Code sizes large telemetry payloads

Claude Code's OpenTelemetry export can carry long text, so it applies a content limit: a maximum length for content-bearing attributes such as model responses, tool content, system prompts and raw API bodies.

**The limit.** `CLAUDE_CODE_OTEL_CONTENT_MAX_LENGTH` sets it in UTF-16 code units, and the truncation marker counts toward the total. The default, 61440 or 60 KB, was chosen for backends whose attribute values top out at 64 KB. Lowering it cuts telemetry volume. Raising it, for example to `262144`, makes sense only when the backend accepts larger values.

**The second ceiling.** The OpenTelemetry SDK has attribute limits of its own: `OTEL_ATTRIBUTE_VALUE_LENGTH_LIMIT` and its logrecord and span variants. When one of them is lower than the content limit, Claude Code cuts at the smaller value, which leaves room for the `[TRUNCATED ...]` marker within the SDK limit.

**Avoiding truncation for API bodies.** `OTEL_LOG_RAW_API_BODIES`, disabled by default, emits the full Anthropic Messages API request and response JSON as `api_request_body` and `api_response_body` log events. It has two modes:

- With `1`, bodies travel inline and are truncated at the content limit.
- With `file:<dir>`, untruncated bodies are written to disk, and the event carries a `body_ref` pointer.

Either mode can expose the entire conversation history. Enabling it implies consent to all that `OTEL_LOG_USER_PROMPTS`, `OTEL_LOG_TOOL_DETAILS` and `OTEL_LOG_TOOL_CONTENT` would reveal.

**Bodies are not always the complete record.** In Code Mode, `OTEL_LOG_TOOL_DETAILS` and `OTEL_LOG_TOOL_CONTENT` can deliver output to the backend that the raw bodies don't contain. An untruncated body on disk doesn't stand in for those two variables there.